Two things can go wrong before any Claude API response arrives: the connection fails, or the SDK stops waiting (a client timeout). In Python the timeout class goes first, since the connection class includes it (`send_request` is your own function):

```python
try:
    send_request()
except anthropic.APITimeoutError:
    ...  # client timeout
except anthropic.APIConnectionError:
    ...  # other failure before a response
```

TypeScript uses `APIConnectionTimeoutError` and `APIConnectionError` in the same roles. In C#, the connection failure is `AnthropicIOException` and the timeout is .NET's `TaskCanceledException` from `System.Threading.Tasks`.